**Worked example: reading spend numbers from the Claude Enterprise Admin API**

An admin at an organization billed in USD wants to know how much room three members have left. The admin uses the Claude Enterprise Admin API (public beta, for Enterprise plans with usage credits enabled) and calls `GET /v1/organizations/spend_limits/effective`. The response covers every current member and gives the effective limit (the cap that actually applies), its `source`, and period-to-date spend.

**First member.** The limit is `"50000"` and `period_to_date_spend` is `"41280.125"`. Both are strings in minor units of the billing currency, which means cents here. The spend figure counts usage credit accrued since the current period started and may include a fraction. Decimal arithmetic in Python avoids binary floating-point trouble on large values:

```python
from decimal import Decimal

limit = Decimal("50000") / 100       # 500.00 USD
spent = Decimal("41280.125") / 100   # 412.80125 USD
left = limit - spent                 # 87.19875 USD
```

This member has no per-user override, so the limit is inherited. It could come from the seat tier, from a group if the organization uses group-based limits, or from the organization-wide default, and `source` shows which.

**Second member.** The `amount` is `null`. There is nothing to subtract from, because `null` means unlimited.

**Third member.** The `amount` is `"0"`. Usage credits are disabled for this person, which is the reverse of the second case, so a report must not merge the two values.

All these figures belong to a `period`, the recurring window over which a limit is enforced and spend resets. Today that is always `"monthly"`. The field is an open string that may gain values, so the report should pass an unknown period through as opaque and keep running.